Models from before Claude 4.6 get thinking (Claude's internal reasoning) through a token budget in the Claude API. With `MaxTokens` at 8000, a budget of 2048 is valid. A budget of 512 is under the 1024 minimum, and 8000 breaks the rule that the budget stay below `MaxTokens`.

```go
// inside anthropic.MessageNewParams
MaxTokens: 8000,
Thinking:  anthropic.ThinkingConfigParamOfEnabled(2048),
```

In the Anthropic Go SDK, the function taking that budget is `anthropic.ThinkingConfigParamOfEnabled(N)`. Opus 4.6 and Sonnet 4.6 deprecate it, while Opus 4.7+, Sonnet 5+ and Fable / Mythos 5/5.1/5.2 reject it with a 400.